Switching off both web tools for a Claude Managed Agents agent takes two entries, one per tool, in the agent toolset's per-tool list. With the Anthropic Go SDK that list is `Configs`. Fetching is disabled through `anthropic.BetaManagedAgentsWebFetchToolConfigParams` under `OfWebFetch`, and searching through `anthropic.BetaManagedAgentsWebSearchToolConfigParams` under `OfWebSearch`, each with `Enabled` set to `anthropic.Bool(false)`. The toolset then goes in `Tools` for `client.Beta.Agents.New`.

```go
toolset := &anthropic.BetaManagedAgentsAgentToolset20260401Params{
    Configs: []anthropic.BetaManagedAgentsAgentToolConfigParamsUnion{
        {OfWebFetch: &anthropic.BetaManagedAgentsWebFetchToolConfigParams{Enabled: anthropic.Bool(false)}},
        {OfWebSearch: &anthropic.BetaManagedAgentsWebSearchToolConfigParams{Enabled: anthropic.Bool(false)}},
    },
}
```